The assistant for a vending-machine operator began with one ability, reading a machine's stock level. Last week it gained a second, reading the coin-box total. Since then, a question about both numbers sometimes leaves one lookup unrun. The Python loop still picks its work with `next(block for block in response.content if block.type == "tool_use")`.

The Claude API expresses each request to run a tool as a `tool_use` content block. When `claude-opus-5-6` has several independent calls to make, it might put several of these blocks in one response, and `next(...)` returns only the first. Once a second tool is in the `tools` array, the loop has to visit every block:

```python
for block in response.content:
    if block.type == "tool_use":
        result = run_tool(block.name, block.input)
```

Here `run_tool` is the developer's own function for executing a tool. All the results then go back together in a single user message.